A food-truck collective's daily-location poster shares a job template with older projects, and that template still exports `ANTHROPIC_AUTH_TOKEN`. The developer selects a new profile and sees clean output, so he assumes that the new identity is in use.

Clean output proves nothing here. When `ANTHROPIC_API_KEY` or `ANTHROPIC_AUTH_TOKEN` is set, the Anthropic Terraform provider prefers it over a profile and prints no warning. The variable should be taken out of the job or shell.

The one thing that blocks the override is a `profile` argument in the provider block. With it, the block always uses that profile and disregards every other credential in the environment:

```hcl
provider "anthropic" {
  profile = "trucks-ci"
}
```

Only the profile's name goes there. A key or token written in the block would end up in plan files.